While working on a fitness-coaching app in his development workspace, an engineer needs a quick look at the model list under his production login. His habit is to change the default login, run the command and change back, and last week he forgot the last step.

Anthropic's `ant` CLI for the Claude API can run a single command under a named profile (a saved login from `ant auth login`) while the default stays put. Either form works:

```sh
ant --profile prod models list
ANTHROPIC_PROFILE=prod ant models list
```

Neither line needs `ant profile activate`, the command that switches the default profile. The two forms differ when `ANTHROPIC_API_KEY` or `ANTHROPIC_AUTH_TOKEN` is exported. Those variables override every profile, except that from `ant` 2.17.0 a profile passed with `--profile` wins. In a shell with a stale key, the flag is the form that reaches `prod` on those versions.